In Maven, the range `[2.0.0,3.0.0)` accepts 2.x releases and excludes 3.0.0, which is the constraint a Java project applies when using Anthropic's SDK with Claude on the `bedrock-runtime` endpoint of Amazon Bedrock. Gradle's equivalent is `2.+`. Running Anthropic's model-listing example calls for `software.amazon.awssdk:bedrock` too. The range goes on two dependencies, `anthropic-java` and `anthropic-java-bedrock`:

```xml
<dependency>
    <groupId>com.anthropic</groupId>
    <artifactId>anthropic-java</artifactId>
    <version>[2.0.0,3.0.0)</version>
</dependency>
<dependency>
    <groupId>com.anthropic</groupId>
    <artifactId>anthropic-java-bedrock</artifactId>
    <version>[2.0.0,3.0.0)</version>
</dependency>
```